# Keep sending `skills-2025-10-02`, or remove it?

The Claude API's Skills API, which creates and manages Agent Skills, is no longer in beta and works without a beta header. Migration is a choice: requests carrying `skills-2025-10-02` still succeed and still return beta-shaped responses, while requests without it receive the current shapes. These questions show what needs changing first.

**Does anything depend on a refused delete?** With the header, deleting a Skill fails with a 400 error as long as a version exists. Without it, the Skill and every version are deleted together, so code that relied on the refusal needs its own check. The opposite case flips as well: removing a Skill's sole version is permitted in the beta, leaving no versions, but yields a 400 error without the header. There, upload a replacement first or delete the whole Skill.

**How does the code find the newest version?** Beta clients read `latest_version`, an epoch-microsecond string such as `"1759178010641129"`. Current clients read `latest_version_id`, for example `"skver_01AbCdEfGhIjKlMnOpQrStUv"`, and can resolve it in one request with `GET /v1/skills/{skill_id}/versions/latest`.

**Is `source` compared with a string?** Tests against `"custom"` or `"anthropic"` fit the beta. The field becomes an object like `{"type": "custom"}`, with `"anthropic_example"` as the example catalog value, so read `source.type`.

**Is `directory` read from versions?** The field is gone without the header; in the beta it always equals the Skill `name`.

**Are response types named in the code?** `CreateSkillResponse`, `GetSkillResponse` and the other per-operation types give way to `Skill`, `SkillVersion`, `DeletedSkill` and `DeletedSkillVersion`.